**Q: We listed our regulations during setup of the claude-for-legal AI Governance plugin. I assume the impact assessment just loops through that saved list every time?**

A: Not automatically. Step 3 (regulatory classification) of the `aia-generation` skill opens with a "footprint freshness" pre-check. The `## Regulatory footprint` is the list of regimes captured at cold-start, the plugin's first-run interview, and it reflects the company's posture at that moment. Claude compares it with the use case's affected population and decision type. If the use case adds a population (such as children or EU data subjects) or a decision type (such as hiring or creditworthiness) that the footprint does not contemplate, Claude says so and re-derives the applicable regimes from the company's operating jurisdictions and the decision type rather than iterating over the stale list.